"Re-run failures at higher effort" describes a two-stage Claude cost policy for tasks whose outcome can be checked. Effort governs how much thinking, tool calling, and self-verification the model does. Every task first runs at a low setting, and only the failures run again at a higher one. The policy needs a failure signal such as tests, and a checker that passes bad work lets those failures through. Each first-pass failure also takes two runs' worth of wall-clock time.